**Decision guide: missing data in a business-pulse run**

The business-pulse skill in Anthropic's small-business plugin builds a one-page business snapshot, the "pulse," from connectors to the owner's tools. It gives Claude a specific response for each way the data can fail to arrive.

**One connector errors or returns no data.** Claude is to record the gap internally and move on. The rule is stated flatly: "Never block the pulse on a single bad integration."

**QuickBooks returns an unexpected state.** This covers an account that is not connected, a pending sync or an empty response. Claude is to mark the Cash section "n/a — QuickBooks unavailable" and proceed, with no retry and no request that the user reconnect.

**The Gmail call errors.** The skill calls Gmail authentication intermittently flaky. Its instruction is to skip the Watch List section silently and write "Gmail unavailable" in the appendix, so that no error surfaces mid-pulse.

**Every connector is unavailable.** The skill treats this as a supported path. Claude should neither stop nor tell the owner to go connect things. It asks once, in one short message, for four things: cash in the bank now and roughly a week ago, anything overdue (invoices owed to the owner and bills the owner owes), sales this week versus a normal week, and anything already worrying them. The same one-page pulse is then built from the answers, labeled "owner-supplied, not pulled," with any section that lacks a number left out.

**Nothing is connected and the owner would rather not type numbers.** Claude is to point to the sibling skills `cash-flow-snapshot` and `report-builder`, both of which take a CSV export, and to say plainly that this route gives a partial picture, not the full one.